Suppliers send Farah, a restaurant's bookkeeper, their statements as PDF files attached to short emails. The message text says little, so she wants Claude to summarize the file itself straight from her Google inbox.

Claude's Gmail connector can read an email's attachments under three conditions. The chat must have code execution and file creation turned on. Each attachment must be no larger than 12 MB. Her organization's settings must not prevent it.

Farah turns on Gmail through **+** at the lower left of the message box, makes sure code execution and file creation is on for that chat, and asks Claude to summarize the PDF attached to a supplier's email. The 12 MB limit applies to each attachment, so a 20 MB scan falls outside it while a 3 MB statement fits.